**Q: Which tools is the `review-pr-ci` command in claude-cookbooks allowed to use?**

The command file, `.claude/commands/review-pr-ci.md` in the anthropics/claude-cookbooks repository, lists them in the `allowed-tools` field of its frontmatter, the metadata block at the top of the file:

```
allowed-tools: Bash(gh pr diff:*), Bash(gh pr view:*), Bash(gh pr review:*), Bash(git diff:*), Bash(git log:*), Task, Read, Glob, Grep
```

Five entries are Bash patterns. Three of them cover GitHub CLI pull request commands (`gh pr diff`, `gh pr view` and `gh pr review`), and two cover Git commands (`git diff` and `git log`). The remaining four entries are the Task, Read, Glob and Grep tools. The command uses Task to hand the pull request's changes to a `code-reviewer` subagent.